Kwame is coordinating a trade show, and twelve coworkers need the venue details and schedules he collected in a private Claude project. Their email addresses are already in a spreadsheet, and he would rather not type each one.

Project sharing on Claude's Team or Enterprise plans handles this. Kwame clicks the "Share" button to the right of the project name. In the window that appears, he adds people from his organization by name or email address. To add all twelve in bulk, he copies the list of addresses and pastes it into the "Add people or groups" field. Then he selects a permission level, either "Can view" or "Can edit."

These steps share the project and its knowledge base with the new members. Kwame's own chats in the project remain private unless he chooses to share them.